Firmographic context, or information describing a company, is gathered after the person has been enriched and before the contact card is presented. The input for this lookup is the domain of the person's company. In the enrich-lead skill of the Apollo plugin for Claude Code and Cowork, Claude is told to make the lookup with the tool `mcp__claude_ai_Apollo_MCP__apollo_organizations_enrich`.